Neither the reach of Anthropic's data use terms nor the ability to ask for legacy zero data retention (Legacy ZDR) depends on how a Claude deployment in Microsoft Foundry is hosted. The terms cover the calls in both cases, and an eligible customer may request Legacy ZDR in both cases, with Anthropic deciding whether to approve it. The two options that these rules span are named Hosted on Anthropic and Hosted on Azure.